Answering yes to each paused tool call is something a Claude Managed Agents (beta) client must not do, and with no one watching the run the right answer is no. The decision logic is yours to write, as an `approve()` function that consults a person or a rule. Its verdict goes back to the session, tied to the paused call by the tool-use event's ID, in a `user.tool_confirmation` event. The TypeScript shape, passed in `events` to `client.beta.sessions.events.send`, is:

```typescript
{
  type: "user.tool_confirmation",
  tool_use_id: event.id,
  result: (await approve(event)) ? "allow" : "deny",
}
```